**`inspection-to-capa` and export freshness**

The `inspection-to-capa` skill in Anthropic's Claude for Manufacturing plugin tells Claude to check the freshness of every export before correlating on it. It also requires the coverage window of each data source to be stated in the evidence appendix, one of the chain's outputs. The skill's reason is that a scheduled export that silently stopped produces a timeline with a hole in it, and "the hole looks like an absence of evidence rather than an absence of data."